Gareth, a long-only fund manager, holds a utility stock that has produced no headlines for half a year. He asks himself whether there is any need to revisit his reasons for owning it while things stay quiet.

The thesis-tracker skill, found in the equity-research plugin of Anthropic's anthropics/financial-services repository, says there is. It advises reviewing investment theses "at least quarterly, even when nothing dramatic has happened". An investment thesis here is the short core argument for a long or short position, backed by supporting pillars and a list of risks.

Quarterly is the minimum, and the review does not depend on news arriving. By that standard Gareth's review is overdue. He can start one with a trigger phrase such as "thesis check" or "is my thesis still intact", and look again at the scorecard that sets each pillar's original expectation beside its current status.